**Q: I keep seeing "big model plans, small models execute" in connection with Claude Managed Agents. What does that setup look like in practice?**

That's the orchestrator pattern, shown in a Claude Cookbook notebook published July 2, 2026, for Claude Managed Agents (beta `managed-agents-2026-04-01`). The work is divided between two models. A frontier model, the orchestrator, plans the research and synthesizes the final answer, but it never touches a raw web page. Cheap worker models do all the reading, each in its own context window and in parallel, and they report distilled findings back to the orchestrator. In the notebook's example, the orchestrator sends one brief per park to parallel search workers, and only those workers reach the open web, through web search and page fetch.